A `source-extract` dispatch in the `/pre-meeting` skill of Anthropic's Claude for Financial Advisors plugin receives five things: the household identity, the one system to query, the tool names Claude found for that system, the field schema for that data source, and the review window, or a plain statement that it reads current state and has none. It returns a filled schema block. Tool names must be full, exact and complete, never a guessed prefix or a shorter list, because a read calls only the system tools it is given by name. A question put to a system's own assistant counts as a read of that system.